**Worked example: from a tracked gap to a marked-up section with `/policy-redraft`**

A compliance counsel using the regulatory-legal plugin from Anthropic's anthropics/claude-for-legal repository has an open gap in the plugin's gap tracker and says "draft the policy fix." That phrase is one of the triggers for the `/policy-redraft` skill, along with "redraft the policy", "mark up the policy" and a hand-off from gap-surfacer. The skill accepts `[GAP-ID or gap description]` as its argument.

She gives the `GAP-ID`, so the skill directs Claude to load that entry from this file, or from its matter-level equivalent:

```
~/.claude/plugins/config/claude-for-legal/regulatory-legal/gap-tracker.yaml
```

She could instead have described the gap, in which case Claude would capture the requirement, the regulation and the affected policy. A diff summary pasted from `/regulatory-legal:policy-diff` output would also have served.

Suppose the gap can be closed by changing one word. The smallest-possible-edit rule then calls for changing that word alone, because a word is struck before a sentence, a sentence before a paragraph, and a paragraph before a section. Deleted wording appears as `~~struck text~~`, inserted wording appears in bold, and an inline comment gives the reason for the change. Sections that the gap does not affect are left alone, with no restyling.

Suppose also that an effective date in the draft came from model knowledge. It must carry a `[verify]` tag in the redraft itself, and a mention in the memo is not enough. Thresholds, citations and requirements from model knowledge or an unverified origin are treated the same way.

Finally she asks Claude to close the gap. The skill has Claude decline, since closure requires the policy owner to apply and approve the redraft, and offer to update the tracker once she reports that the change has been reviewed, applied and approved.